**Q: I've worked with GraphQL for years, and my understanding is that checking the `errors` array isn't enough with TRES Finance report exports. Is that correct?**

That's correct. The tres-report-create skill for TRES Finance describes two error channels, and both need checking. In the first, the trigger returns HTTP 400 with the problem under `error` / `error_type`, while the GraphQL `errors` field is empty or absent. The skill treats any non-empty `error` as a hard failure, and success must not be reported. In the second, the trigger returns 200 but the report later finishes with `status: ERROR`. Success therefore requires no `error` or `error_type` on the trigger and a `status` that reaches `DONE`. The skill's wording is: "Never assume success from a 200 alone."